How can the owner of a documentation-site generator prove that his agent reaches GitHub as the right account, when the sandbox never holds the token? He has self-hosted Claude Managed Agents with the egress gateway on, plus an environment variable credential named `GITHUB_TOKEN` that lists `api.github.com`.

One real request exercises the whole path. He creates a session with the vault that holds the credential, then asks the agent to run:

```bash
curl -sS -H "Authorization: Bearer $GITHUB_TOKEN" https://api.github.com/user
```

Inside the sandbox, `$GITHUB_TOKEN` expands to a placeholder that starts with `cma_ph_`. The gateway, a proxy that carries the sandbox's internet traffic, replaces that placeholder in the `Authorization` header with the token. When the command prints the profile of the GitHub account that owns the token, the replacement took place. A `403` from the gateway means instead that the requested host isn't on the allowed list.